The Rust SDK for the Claude API became available as a public beta on December 16, 2026, and Anthropic attached a versioning warning to it. Until this software development kit reaches version 1.0, breaking changes may appear in its minor releases. Rust code written against one pre-1.0 minor release may therefore need changes to work with a later one.